Skill and plugin scanning, the check for malicious content that Claude runs on third-party skills and plugins in Enterprise plans, works in the background. Most scans finish in about one to two minutes. Because results are cached, uploading the same skill a second time returns a result almost instantly.